# The summarization call is an ordinary model call

Behind each on-demand compaction request on the Claude API (beta header `compact-2026-09-04`) is a summarization call: Claude reads the conversation and writes the text that becomes the `compaction` block. Much of the feature's behavior follows from that call being treated like any other request.

It has full input. The summarizer is given the whole conversation, including earlier thinking, regardless of whether the application supplies its own `instructions`. Because it is a model call, it can also call a tool when it should be summarizing, so custom `instructions` should list what to retain and tell the model not to call tools, as in "Preserve every entity and field name agreed so far, and the user's latest open request. Do not call tools; respond with the summary text only."

It is under the usual safeguards. The call may be declined, ending with `stop_reason` `"refusal"`, and `stop_details` then gives the policy category. It may also end with `"end_turn"` having written no text. The application's response to either is to continue without a summary.

It is billed. A call that yields nothing is still charged and still recorded in `usage.iterations`; the entry shows zero usage only when no call could be made. The response's `stop_reason` is whatever the summarization call ended with.

Its output is model-written text and can contain confidential values. The default prompt on Claude Opus 5.6 and Claude Sonnet 5.6 directs Claude to exclude values that the system prompt or system messages say not to reveal, while preserving the rule guarding each value and permitting user-shared content. Custom prompts should repeat those directions, and the summary should stay hidden from end users either way.